A founder has spent weeks making small tools with AI and now feels he understands it personally, but his company still works the way it always did. He wants to know what comes next. Canto CEO Wain Kellum addressed this sequence in Anthropic's "Voice of the CEO" interview about moving Canto to agents on Claude. A CEO should first become a builder, he said, and "Then the work is cultural." He named three parts: changing how people work, changing each leader's view of their own job, and putting measurements in place to track progress. Canto's own examples included a Claude touchpoint in managers' weekly 1:1s and an impact score metric for engineering productivity. Kellum also warned against expecting a finish line: "The work is never done."